One entry in `tools`, and nothing billed for the filtering code beyond standard token costs: this is what a developer faces when `claude-opus-5-6` filters web search results with code in the Messages API. The API sets up the code execution that the request needs, so the code execution tool stays out of the list.

```json
{"type": "web_search_20260318", "name": "web_search"}
```

It works because `web_search_20260209` and later versions default `allowed_callers` to `["code_execution_20260120"]`. The feature running behind that default is dynamic filtering.